A developer of a podcast-editing service has edited `cma-values.yaml` so that the sandboxes of self-hosted Claude Managed Agents on Kubernetes send traffic through a proxy. He applies the file, and Helm halts with a conflict over `.spec.replicas`.

The proxy is the egress gateway, and its sandbox-side settings take effect through this upgrade:

```bash
helm upgrade cma kubernetes/chart --namespace cma -f cma-values.yaml --wait
```

An earlier installation step, for environments that have already run sessions, scales the `cma-dispatcher` deployment to zero replicas while old sandboxes are deleted. This upgrade starts the dispatcher again. When it stops on the `.spec.replicas` conflict, the fix is to scale the dispatcher to one replica by hand:

```bash
kubectl -n cma scale deployment cma-dispatcher --replicas=1
```

After that, he reruns the same `helm upgrade` command, from the top directory of the installed release's archive.